Before a multi-agent system is altered at all, each chain of agents used in production should be matched to an eval task, because an eval cannot see a failure on a chain it never exercises. The failure most expected is one agent finding something that the next agent never receives. Anthropic's single-agent-loop-kit skill calls this a dropped handoff and makes the coverage check part of its baseline step, under "Check the chains".